**The `"previous_message_not_found"` cache miss reason**

`"previous_message_not_found"` is the `type` of the `BetaCacheMissPreviousMessageNotFound` object, one possible `diagnostics.cache_miss_reason` in a response from Claude's beta Messages API. It means that the API doesn't have a stored record of the request that `diagnostics.previous_message_id` references. This reason does not mean that the current request changed.

```json
{"diagnostics": {"cache_miss_reason": {"type": "previous_message_not_found"}}}
```